**Q: My Claude grader returns reasoning plus a verdict. How do I pull out only the verdict in Python, and what if it's missing?**

Use a regular expression on the verdict tags, as the Claude Cookbook recipe "Building evals" (March 3, 2024) does. Here `build_grader_prompt` creates messages asking Claude to reason in `<thinking>` tags and put 'correct' or 'incorrect' in `<correctness>` tags. `client` is your API client and `MODEL_NAME` is your chosen model.

```python
import re

def get_completion(messages):
    response = client.messages.create(model=MODEL_NAME, max_tokens=2048, messages=messages)
    return response.content[0].text

def grade_completion(output, golden_answer):
    messages = build_grader_prompt(output, golden_answer)
    completion = get_completion(messages)
    pattern = r"<correctness>(.*?)</correctness>"
    match = re.search(pattern, completion, re.DOTALL)
    if match:
        return match.group(1).strip()
    else:
        raise ValueError("Did not find <correctness></correctness> tags.")
```

The function returns only the stripped label and ignores the thinking. When the tags are absent, it raises a `ValueError` instead of returning a grade.